**Which types should I learn first?**

*Just starting with the Claude Agent SDK for Python, and there are a lot of class names. Is there a short list?*

The main types fall into three groups. Configuration lives in `ClaudeAgentOptions`. Message types are `AssistantMessage`, `UserMessage`, `SystemMessage` and `ResultMessage`. Content blocks are `TextBlock`, `ToolUseBlock` and `ToolResultBlock`. A common pattern checks the message type first and then looks at the blocks inside it, as in this loop that prints only Claude's text:

```python
from claude_agent_sdk import query, AssistantMessage, TextBlock

async for message in query(prompt="Hello Claude"):
    if isinstance(message, AssistantMessage):
        for block in message.content:
            if isinstance(block, TextBlock):
                print(block.text)
```